A role in self-hosted Claude Managed Agents, such as `developer` or `user`, governs what a caller can request with their own token and nothing beyond that. It places no limit on code that an agent runs, which can call the server with any credential found in its sandbox. One credential to watch is the environment key: it can read events and post tool results in every session of its environment. Give each session its own sandbox and keep that key out of it. The getting-started and Kubernetes stacks are built this way.